Method and path, host, beta header, API version, masked credential: that is the order in which the example HTTP trace begins when the Claude API's `ant` command-line tool lists agents with tracing switched on.

```text
GET /v1/agents HTTP/1.1
Host: api.anthropic.com
Anthropic-Beta: managed-agents-2026-04-01
Anthropic-Version: 2026-10-21
Authorization: Bearer <REDACTED>
```

More output follows these lines, since the trace includes the response as well and covers headers and body. Agents are a beta resource, and the command behind this stderr output is `ant --debug beta:agents list`.